Showing a PDF page on an HTML canvas in the browser involves a viewport, an object obtained from the page at a chosen scale such as 1.5 that supplies a height and width. The canvas is sized to those values, its `'2d'` context is retrieved, and context and viewport are passed together to the render call, whose `.promise` is awaited. Anthropic's PDF skill reference in anthropics/skills does this with `getViewport` and `render` from pdfjs-dist, the PDF.js package.

```javascript
const viewport = page.getViewport({ scale: 1.5 });
const canvas = document.createElement('canvas');
canvas.height = viewport.height;
canvas.width = viewport.width;
const context = canvas.getContext('2d');

await page.render({ canvasContext: context, viewport: viewport }).promise;
```